`Start`, called on `otel.Tracer("my-service")` in OpenTelemetry for Go, opens an application span (a timed unit of work in a trace) and returns it together with a new `ctx`.

```go
ctx, span := otel.Tracer("my-service").Start(ctx, "summarize_issues")
defer span.End()
// ... pass this ctx to the SDK call ...
```

Giving the returned `ctx` to an Anthropic Go SDK call produces three levels. Here `summarize_issues` is the outermost span, the SDK span is contained in it, and the Claude API span is contained in the SDK span.